# Decision guide: which latency metric should a Claude agent target?

Two measures compete when tuning an agent on the Claude API. Time to first token (TTFT) is the wait before any response appears, and time to last token (TTLT) is the wait for the entire final response. The Claude Cookbook "Latency Optimization on the Claude API" (November 2, 2026) illustrates the choice with Acme Insurance, a fictional insurer running one agent in two products.

| Product | What the user experiences | Target |
|---|---|---|
| Phone line (voice agent) | Silence until the agent responds | TTFT |
| Chat agent | A working indicator, then a full result | TTLT, with a slightly longer wait acceptable |

**Do you have an eval yet?** If not, build one before changing anything. Several latency levers give up capability or money in exchange for speed, and only an eval shows the overall effect. The cookbook's eval scores accuracy, TTFT, TTLT and cost per task.

**What evidence backs a lever?** The cookbook tests each one on 154 insurance desk-agent tasks with eight simulated tools, through live demos you can rerun and a recorded sweep of 33 configurations across Claude Opus 5.5, Claude Sonnet 5.5 and Claude Haiku 5.5. Acme's targets are its own; yours depend on your product, users and tolerance for errors.

**Are rare stalls the problem?** Then limit the longest task. In the `anthropic` Python SDK, a timer can close an open stream when the remaining seconds, `left`, run out:

```python
watchdog = threading.Timer(left, stream.close)
watchdog.start()
try:
    message = stream.get_final_message()
finally:
    watchdog.cancel()
if time.perf_counter() >= deadline:
    raise TimeoutError
```

Closing the connection stops the read with an error, and the final check rejects a reply the timer may have cut short.